**Which tier a company's own plugin catalog falls in**

Suppose your organization publishes a marketplace, a catalog of Claude Code plugins, or a coworker shares one. Its closeness to you does not affect how it is classed, because Claude Code marketplaces are sorted into tiers by name. Only Anthropic's official names and Anthropic's community names lead to the official and community tiers. Anything else, the coworker's and the organization's catalogs included, counts as third-party.